# Every Claude Desktop user asked to consent to bootstrap values

Consent requests that reach each user for values delivered through bootstrap remote configuration are the result when a Claude Desktop deployment still uses an outdated trust key after October 7, 2026, 12:00 PM Pacific Time. From then on the setting reads `false`. Release v1.40609.0 (2026-08-27) announced the change and told administrators to adopt `trustBootstrapDelivery` in place of the deprecated `trustBootstrapLocalExec`.